A technical lead is planning next quarter's work and needs a sense of how hard it is to connect a product to Anthropic's models. Hostinger's experience is one data point. Dainius Kavoliunas, Head of Product for Hostinger Horizons, led the project that built Claude into that AI website and app builder, and he said the implementation proved remarkably straightforward. In his words: "Integrating Claude family models was a breeze." He credited the documentation: "The API documentation made it simple, clear and fast to get started." An API is the interface through which software sends requests to the model. According to Anthropic's case study, Hostinger combined Claude with infrastructure it already had. The lead should treat Kavoliunas's remarks as one customer's account of its own integration.